`bootstrapHeaders` and `bootstrapHeadersHelper` are Claude Desktop settings for third-party (3P) deployments, added in v1.32885.1 (2026-08-18) to authenticate the bootstrap configuration fetch with a service-account credential. `bootstrapHeaders` held a set of static headers sent on every fetch. `bootstrapHeadersHelper` held the absolute path of an executable that printed headers as JSON, for a rotating token, and its output was merged over the static headers. Together they replaced `user:password@` embedded in `bootstrapUrl`. Diagnostics masked the header values, and the app accepted both keys only from device management or a local configuration file.